Two items share a quarter on the roadmap of a firm that sells a Claude-based phishing simulation product. First, bring employees' own Claude prompts under the safeguards that clients get. Second, apply for access to Anthropic's cyber program. The project manager treats them as unrelated tickets.

They interact. The first item is Enterprise Frontier Safeguards (EFS), in beta on Claude Platform, and it requires linking the firm's internal organization (the separate one for staff use) to the organization that carries customers' traffic. Linking can rule out some Cyber Verification Program access levels, and the link can't be undone afterward.

So a conversation goes ahead of the first ticket. A company that plans to apply for one of those access levels asks its Anthropic account team before linking. The program is described at https://support.claude.com/en/articles/14604842.